**Q: I was browsing the partner-built Zoom plugin in the anthropics/knowledge-work-plugins repo and found a skill named `ui-toolkit/web`. What is it for, and can I run it myself?**

A: It is a reference skill for the Zoom Video SDK UI Toolkit, a prebuilt video interface library. The skill is meant for use after a request has been routed to a web video workflow, when you want prebuilt React UI instead of building a fully custom Video SDK interface. Its frontmatter marks it as not user-invocable and lists trigger phrases, including these:

```yaml
name: ui-toolkit/web
user-invocable: false
triggers:
  - "ui toolkit"
  - "zoom ui"
  - "prebuilt video ui"
  - "video conferencing ui"
  - "uitoolkit"
```